One tool out of six is blocking a launch. On an online course platform, modules can contain other modules, and the tool that builds them triggers `Circular $ref detected`. The developer wonders whether the enrollment lookups must also stop being callable from Claude's scripts.

They don't have to. Programmatic tool calling, where Claude's code calls tools from a code execution container (`code_execution_20260120` or later), is set per tool on the Claude API. A self-referencing `input_schema` leaves two routes: remove the cycle from the schema, or leave that tool direct-only. Direct-only means omitting `allowed_callers` or setting it as follows.

On the module-building tool:

```json
"allowed_callers": ["direct"]
```

On each enrollment lookup:

```json
"allowed_callers": ["code_execution_20260120"]
```

With this split, Claude calls the module builder directly, and the other tools in the same request can still be called from code.